A team may keep a code-review prompt on its Model Context Protocol (MCP) server and want to run it against the Claude API. With the Anthropic TypeScript SDK, the application asks its connected MCP client for the prompt by name through `getPrompt`. The returned messages are MCP types, so they need converting before they go into `anthropic.beta.messages.create()`. The beta helper that converts them is `mcpMessages`. Below, `anthropic` is the SDK client and `mcpClient` is the MCP client.

```typescript
import { mcpMessages } from "@anthropic-ai/sdk/helpers/beta/mcp";

const { messages } = await mcpClient.getPrompt({ name: "code-review" });
const review = await anthropic.beta.messages.create({
  model: "claude-opus-5-6",
  max_tokens: 1024,
  messages: mcpMessages(messages)
});
```